Supplier invoices arrive as PDFs at a small furniture shop, and the bookkeeper's nephew is scripting a way to read them. Plain text loses track of which number belongs in which column, so he wants to know exactly where each piece of text sits on the page, using only the command line.

The poppler-utils tool pdftotext can report this with its `-bbox-layout` option:

```bash
pdftotext -bbox-layout document.pdf output.xml
```

The command reads `document.pdf` and writes XML to `output.xml`. That XML contains precise coordinates for each text element, given as bounding boxes, meaning the rectangles that enclose the text. The pdf skill's REFERENCE.md in Anthropic's anthropics/skills repository lists this command among the advanced features of poppler-utils and calls it "essential for structured data", which is the kind of content an invoice holds.